**Questions and answers: what deletes a Security posture attestation**

A Security posture attestation, made in claude.ai, states how an organization stands on a security control. Anthropic stores its fields (such as the value and the attesting account) and its comment (the saved written answer).

**What ends storage?** Two events do. Someone clears the attestation, or Anthropic deletes it along with the organization. Until then, the fields and comment are stored.

**Does an expired attestation get deleted?** No. Reaching the end date or ending automatically leaves both parts in place. The passing of the organization's custom conversation retention period also removes neither part.

**Does turning Security posture off erase attestations?** It does not. When the feature is turned off or not available to the organization, fields and comments are kept. During that time nobody can view or clear attestations or comments on the Security posture page.

**Will a data-handling setting shorten retention?** Customer-managed encryption keys (CMEK), zero data retention (ZDR) for Claude Code, and a HIPAA-ready Enterprise plan all leave the storage period for fields and saved comments unchanged. ZDR for Claude Code, despite its name, stores both parts.

**Is the comment always gone after a clear?** Not in every case. An error while someone clears or replaces an attestation might leave its comment stored.

**Does a clear remove every trace of who attested?** The Activity Feed can hold a separate record of who attested, which excludes the comment. That record is not deleted by clearing or replacing the attestation, by deleting the person's account, or by deleting the organization.